**A repository returns to a Bundle that was cleared**

After both lists of a Claude Tag Bundle were emptied, an entry can show up again when the GitHub App regains a repository or a disconnected GitHub organization is reconnected. The Bundle held that access all along, hidden from reads in the beta Claude Tag API (Claude Enterprise organizations only). Removing it is done in claude.ai, except for repositories that the GitHub App stopped reaching: adding the organization's wildcard, as below for `acme`, drops access to those.

```json
{"repositories": ["acme/*"]}
```

The wildcard itself grants write access to every repository that the App reaches in `acme`. Both cases belong to the access the lists leave out.